Saved logins let Claude sign in to websites with a stored username and password, and they hold one login per site. If the site rejects the password, Claude may remove the login you just saved. The feature may not be available on every site, and where Claude can't save a login, you won't see the option to save it. Saved logins are in beta, with a gradual rollout on Pro, Max, and Ultra plans in the US.